A computer science student working on a class project gets a "Permission denied" message when setting up audio for a Zoom app on a Linux laptop. She has installed everything and suspects her account lacks some right.

The Zoom plugin's PulseAudio guide for the Zoom Video SDK on Linux (partner-built/zoom-plugin in anthropics/knowledge-work-plugins) lists this among its common issues. Its remedy is to add the current user to the audio group:

```bash
sudo usermod -aG audio $USER
```

Here `$USER` stands for her own login name. Running the command is not the whole fix: the guide says to log out and log in again afterward. She should end her session and sign back in before testing PulseAudio and the SDK once more.